**Glossary of Claude Messages API stream terms**

The first four entries appear in the order in which a client meets them in a streamed response.

**`message_start`.** The opening event. It holds a `Message` object that has no `content` yet.

**Content blocks.** The series that follows `message_start` and fills the Message's `content`.

**`message_delta`.** An event sent after the content blocks, at least once and possibly several times, to signal top-level changes to the final `Message`.

**`message_stop`.** The closing event of the flow.

**Whole block.** A content block that receives no `content_block_delta` events because it arrives complete. Three kinds behave this way: server tool results (`web_search_tool_result` is one), the `fallback` block, and `redacted_thinking` blocks. The last kind has an exception, since it is not delivered this way when the request asks for token estimates.

**`fallback` block.** The block placed at each model boundary of a server-side fallback.

**`input_transformations`.** An array that the `Message` in `message_start` also carries when the request sends the `thinking-binding-controls-2026-08-01` beta header. If a server-side fallback occurs mid-stream, the last `message_delta` event repeats the array with the serving model's entries.

**`incomplete: true`.** A flag that can appear on a `content_block_stop` event, provided that the request enables Resumable Messages, which are in beta. The flagged block is excluded from the final `content`. Client code should neither parse the block's tool input nor wait for its thinking signature.